**Two prompt drafts, same task. Quickest way to see which one Claude handles better?**

The Developer Console, Anthropic's web interface for the Claude API, gained an output comparison mode on July 9, 2024. It places the outputs from different prompts side by side, so you can read what each draft produced next to the other without pasting responses into a separate document. If you also need cases to test the drafts with, the Developer Console release on that same date added automatic test case generation for prompts, using Claude.